Once a year, a crossword publisher wants its clue-editing helper to follow sillier instructions for the April Fools' issue. The developer's habit has been to clone the whole helper, change a few sentences and remember to delete the clone afterward.

Claude Managed Agents makes the clone unnecessary. `model`, `system` (the system prompt) and `tools` are set on the agent object, the persisted, versioned definition created with `POST /v1/agents`. A session, which is one stateful interaction with that agent, can override any of them. The developer starts the April Fools' session at `/v1/sessions`, references the usual agent by ID and overrides `system` on the session.

The override holds for that session only. Other sessions that reference the same agent keep the regular prompt. The agent must still be created beforehand, because an override doesn't remove that prerequisite.